**Q: My plugin evals in Claude Code have access to built-in tools I'd rather they didn't touch. Can I block particular ones, like the Agent tool?**

You can, starting with Claude Code 2.1.299, which added two ways to do it in `claude plugin eval`. One is the `--disallow-tools` flag on the command. The other is a case field named `disallowed_tools`, written into an eval case. Both serve the same purpose: keeping specific built-in tools out of eval runs. Agent is the tool the Claude Code changelog names as its example.